A test pull request that shows no **Claude Code Review** check run while Code Review in Claude Code is being set up calls for three confirmations by an Owner or Claude Ship admin. Does the Claude GitHub App have access to the repository? Is the repository listed under **Repositories**? Is the switch under **Review** turned on? The last two are answered on the settings page **Organization settings > Claude Ship**.